`CHARACTER_LIMIT` is a module-level constant, placed in `constants.ts`, that sets the maximum size of an MCP tool's response in characters. The mcp-builder skill's Node/TypeScript server guide in the anthropics/skills repository sets it to 25000 and says to add it to prevent overwhelming responses. That guide covers v1 of `@modelcontextprotocol/sdk` and is meant only for projects that already depend on v1.

```typescript
// At module level in constants.ts
export const CHARACTER_LIMIT = 25000;  // Maximum response size in characters
```